`default` and `slack_default` are settings levels under `sources.enabled` and `sources.environment_id` in the `anthropic_beta_claude_tag_slack_channel` data source of the public beta Anthropic Terraform provider. In the documented schema, neither lists any nested fields. The same holds for the four options of `settings.reply_mode`, the Claude Tag setting for how Claude takes part in a Slack channel: `always_awake`, `automatic`, `mention_only` and `thread`.

```text
sources.enabled.default
sources.enabled.slack_default
sources.environment_id.default
sources.environment_id.slack_default
```